# Design note: wording for the Linked billing screens in our product

**Context.** We are adding Linked billing, a beta feature of Claude Platform OAuth apps on the Claude API. A customer approves our app once, our back end exchanges the returned authorization code, and a connection then joins their Claude organization to one of our user profiles. We can bill Claude requests to them through it. This note fixes what our interface says before real customers link.

**Before the click**

- *Approver.* Only someone with the Admin or Billing role in the customer's Claude organization can approve. The screen says so.
- *Our account.* The name of the account in our product that is being linked sits beside the button.
- *Their account.* We ask the person to check which Claude account the approval page displays before they approve.
- *Scope of charges.* We state that we bill only the Claude usage that they and their users cause in our product.

Proposed text:

> Linking: Northwind team account. An Admin or Billing member of your Claude organization must approve. On the next page, check the Claude account shown. We bill only the Claude usage that you and your users cause here.

**After the code exchange**

The success message reads "Your Claude organization is linked." We rejected "Billing is active." An organization can link before Anthropic is able to bill it, for instance when it has not set up billing yet, so a completed exchange doesn't support the second claim.

**For support staff**

To confirm a link, look in the Claude Console. The app's **Overview** tab lists the customer and connection ID under **Linked customers**. The **Linked** status on our User profiles page is visible to Admin members only.